Error codes and messages in the Claude Tag API (beta, Claude Enterprise organizations only) follow a few reading rules. A code that isn't documented should be handled by its HTTP status. In a documented message, braces mark a part that varies, and "place" means a channel or workspace. This `runner_pool_restricted` message shows the second term:

```text
settings.environment_id: this place runs on a restricted runner pool, which an organization owner changes in claude.ai
```

Here "this place" refers to the channel or workspace in the request.